**Checkpoint signature verification in four steps**

Checkpoint signature verification for the Access Transparency transparency log (beta, Compliance API) works on a signed note made of a body, a blank line and signature lines.

1. Base64-decode the value that ends the signature line.
2. Find the entry from `GET /v1/compliance/transparency_log/keys` whose `log_keys[].key_hash` equals the first 4 decoded bytes.
3. Treat the bytes left over as the signature.
4. Check that signature over the note body, defined as all bytes preceding the blank line, with the body's trailing newline included.